Say an agent in a self-hosted Claude Managed Agents sandbox (beta) creates one memory file, modifies a second, and deletes a third, and then the run is cut short in an orderly way. The first two changes reach the memory store and the store directories get cleaned up. The third memory is still in the store, provided no previous sync had removed it. This uploads-without-deletions outcome is what happens when you stop the worker gracefully during a session or stop the session's work item.